Devi, an analyst at a property company, wants an agent to produce a researched brief and then a short investor summary based on it, each held to its own standard. Her first idea is to launch both checks together in one session.

A Claude Managed Agents session runs one outcome at a time, but outcomes can be chained. An outcome (beta) is a loop in which a writer agent revises its work until a separate grader passes it against a rubric or a cap is reached. Devi sends a `user.define_outcome` event for the brief and watches `span.outcome_evaluation_end` events for a terminal `result`. In Python, the set to test against is:

```python
TERMINAL = {"satisfied", "max_iterations_reached", "failed", "interrupted"}
```

Once the loop terminates, the session is conversational again. Her next `user.define_outcome` event, for the summary, starts a new outcome.